**What happens to Chat and Chat + Claude Code seats at renewal**

The next contract renewal is the point of change for existing usage-based Claude Enterprise organizations with two seat types. To check whether this applies, look at Organization settings > Members for seats labeled Chat and Chat + Claude Code. HIPAA-ready Enterprise organizations also have those labels but are excluded, as they aren't eligible for a unified seat. Other such organizations switch, upon signing a new contract, to the single Enterprise seat model.